For a team wiki, the lead developer of a podcast editing service keeps a table of every Claude Platform feature the product uses, with columns for release status and data retention eligibility. A new row is needed for the short status notes their `claude-fable-5-2` agent shows while it calls audio tools.

That row is progress updates, the notes Claude Fable 5.2 writes as `thinking` blocks between tool calls. The status is beta, with the header `thinking-display-updates-2026-08-18`. The feature is eligible for zero data retention (ZDR), and that eligibility has a qualification: restrictions apply to Covered Models.

An accurate entry records both parts, for example "ZDR eligible; restrictions apply to Covered Models." To finish the row, the developer checks whether the model in use is a Covered Model and which restrictions apply to it.